**Upload form for plugins and versions**

A Plugins API upload, used by Claude Enterprise organizations to create a plugin or a new version, takes one of two forms: individual files, or a single archive. An archive is a ZIP file named with a `.zip` or `.plugin` ending, and it may wrap its contents in one top-level folder. Compression must be DEFLATE or STORE, and neither encryption nor symbolic links are permitted. No file within the upload may have a name ending in `.zip`, while packaged MCP servers (`.mcpb`, `.dxt`) are accepted.